For listing pathology images and for getting image metadata, an image region, an associated image or viewer URLs, Claude has tools whose names match each task: `list_images`, `get_image_metadata`, `get_image_region`, `get_associated_image` and `get_viewer_urls`. They come from the Concentriq LS plugin in the Claude marketplace, whose listing says that Claude only works with images the user already has access to in Concentriq.